`BetaToolUseBlock` marks a tool call inside `$message->content` when PHP code iterates the tool runner, the Claude API SDK's beta helper that executes tools automatically. Its `name` property tells which tool Claude called. The same content list can also contain `BetaTextBlock` entries, whose `text` property holds Claude's words. Both classes are in the `Anthropic\Beta\Messages` namespace, and `$runner` here is the value returned by `$client->beta->messages->toolRunner(...)`.

```php
use Anthropic\Beta\Messages\BetaTextBlock;
use Anthropic\Beta\Messages\BetaToolUseBlock;

foreach ($runner as $message) {
    foreach ($message->content as $block) {
        switch (true) {
            case $block instanceof BetaTextBlock:
                echo $block->text, "\n";
                break;
            case $block instanceof BetaToolUseBlock:
                echo "[Tool call: {$block->name}]\n";
                break;
        }
    }
}
```